**I've piled up a lot of permission rules in Claude Code over the months, and I suspect some can never take effect. Do I have to audit them by hand?**

Claude Code gained a check for this in version 2.1.3, released January 9, 2026. That release added detection of unreachable permission rules, along with warnings in two places: in the `/doctor` command, and right after you save rules. The warnings were built to include the source of each rule and actionable guidance on fixing it, so you can tell where a flagged rule comes from and what to change. For an existing pile of rules like yours, start by running `/doctor` on 2.1.3 or later.